**When `ps` and `kill` can't find host processes in Claude Code**

If a Bash command run by Claude Code on Linux can't list a host process with `ps` or `pgrep`, or signal it with `kill`, the command may be running in an isolated PID namespace. That isolation exists so Bash subprocesses can't read host process environments by way of `/proc`. It comes from the subprocess environment scrub, enabled with `CLAUDE_CODE_SUBPROCESS_ENV_SCRUB=1`. Be aware that on both WSL2 and Linux, the same setting can disable the list of credentials that the sandbox hides by default.